**I was told to list "audit logs" as CMEK-protected in our setup notes. Before I do, is that accurate?**

It isn't, so leave them off. On Claude Platform, audit logs are encrypted with Anthropic's key, not with your customer-managed encryption key (CMEK). The Activity Feed and telemetry network traffic such as OpenTelemetry are in the same group. This is intentional: keeping them under Anthropic's key lets you maintain compliance even if your own key can't be used. In your notes, put all three under "encrypted with Anthropic's key," and add that they stay available after CMEK is set up.